A developer at a seed supplier budgets for an image-recognition step in her prompt-screening service, expecting photos of trial plots to arrive with each conversation. She also plans a rule that reads the system prompt.

Neither input will be there. With Inference hooks, the Claude Enterprise feature that sends governed requests to an organization's AI security server for a verdict, the data for `prompt` and `tool_call` events arrives in frames. Prompt and tool call frames never contain system prompts, raw image bytes or raw file bytes.

What they do expose is textual: the messages, tool calls together with their results, and text extracted from attachments. Her rules can match on those. A whole file reaches the server only through a separate file frame, part of the beta file checks for some claude.ai uploads, and only if an Owner turns on **Send file content**.